A helpdesk technician named Priya gets a ticket: an analyst has moved from sales to finance and needs to be with the finance team in Claude. Priya has been hunting through Claude's admin screens for a way to move him.

Her company runs Claude Enterprise with synced groups, so the move happens in the identity provider (IdP), the system such as Okta, Microsoft Entra ID or an equivalent that holds group definitions and membership. Claude reads those groups through the identity sync. Priya should add the analyst to the finance group in the IdP.

Admins commonly mix up two places. When groups sync, who is in a group is changed in the identity provider, while what that group is allowed to do is changed in Claude Enterprise's Organization settings. Had the ticket asked for different permissions for finance, Organization settings would be the right place.